**Q: I've been piecing together end-of-life dates for Claude models from forum posts. There has to be a better way?**

Use the Model deprecations page in the Claude Platform documentation. It records the lifecycle status of every Claude model along with Anthropic's retirement commitment for it:

https://platform.claude.com/docs/en/about-claude/model-deprecations

That makes it the place to check how long a legacy model will stay available. Claude Haiku 4.5 is a good example: its status is Active (legacy), meaning you can still call it although a newer Haiku exists, and its retirement is set for not sooner than October 15, 2026. That wording gives an earliest possible date rather than a fixed shutdown day, so check the page when you plan a migration to Claude Haiku 5.5, the current Haiku model.